`src/tools.ts` in the claude-quickstarts Cloudflare Worker self-hosted sandbox demo contains six `betaZodTool` definitions over the demo's fake filesystem. They have the same shape that `client.beta.messages.toolRunner` accepts. Two of the tools, `glob` and `grep`, compile a `RegExp` from text the model wrote, so the file caps both pattern length and match count.